**Pointing all Opus 4.6 traffic at one Bedrock inference profile**

To make Claude Code send each Opus 4.6 request through a named Amazon Bedrock inference profile, you need two strings: the Anthropic model ID `claude-opus-4-6` and the profile's ARN. Write them as a key and value pair in `settings.json`, under the key that maps Anthropic IDs to provider IDs, which is `modelOverrides`. The ARN shown here is a sample, so substitute the one for your own profile.

```json
{"modelOverrides": {"claude-opus-4-6": "arn:aws:bedrock:us-east-1:123456789012:inference-profile/example"}}
```